**Questions and answers: Aviary Inc.'s Cloudglue plugin for Claude**

*Who makes the Cloudglue plugin, and where is it listed?*
Aviary Inc. makes it. The plugin appears in the Claude marketplace under the name Cloudglue, with an "Add to Claude" link.

*What is it for?*
The marketplace listing describes it in one sentence: "Analyze, search, and extract structured data from video collections using Cloudglue's video understanding platform."

*Which developer tier does it hold?*
Cloudglue holds the "Verified" developer tier.

*What does "Verified" mean in the Claude marketplace?*
A Verified plugin comes from a developer whose identity Anthropic has verified. The definition concerns who the developer is, and the developer named for Cloudglue is Aviary Inc.

*Does the plugin include tools for search?*
It includes two. One is `search_video_moments` and the other is `search_video_summaries`. The names share the prefix `search_video_` and differ in their last word, moments or summaries.

*Does it include tools for segmentation?*
Two tools cover segmentation: `segment_video_camera_shots` and `segment_video_chapters`. Both begin with `segment_video_`, and they end in camera shots and chapters respectively.

*Are those four the only tools?*
No. The two search tools and the two segmentation tools are four of the ten tools that the Cloudglue plugin provides.